A small studio's podcast show-notes generator suddenly fails on every episode. The developer rotates the API key and rereads the request code before noticing that the Claude API status is 402.

That status comes with the error type `billing_error`, and it means there is an issue with billing or payment information. Credential problems have their own code, 401 `authentication_error`, and format problems use 400 `invalid_request_error`, so neither the key nor the request body is the place to look.

Where to check depends on how the studio accesses Claude. The payment details are in the Claude Console at https://platform.claude.com. A team using Claude Platform on AWS checks AWS Marketplace instead.

For the show-notes tool, a useful handler routes 402 responses to whoever manages the account. The SDK's default retry statuses, which are 408, 409, 429, and 500 and above, don't include 402.